**Same employee, two client applications, two `sub` values**

Picture an employee who calls a self-hosted Claude Managed Agents server through two client applications registered in Microsoft Entra ID. The tokens from the two applications carry different `sub` claims, because Entra ID varies that value per application. Left at its default, the server would count the employee as more than one creator of resources. Adding `subject_claim: oid` to the Entra ID issuer entry in the settings file prevents it.